**What has to happen before `tls.crt` goes into `data/`**

Copying a certificate that you issued into a Docker Compose deployment of a Claude Enterprise MCP tunnel is the last move:

```bash
sudo install -m 0600 -o 65532 -g 65532 /path/to/tls.crt /path/to/tls.key data/
```

By then you have created a certificate authority (CA), issued the certificate, added the CA with an Owner, seen the certificate check pass, and removed `setup` from `docker-compose.yaml`, in that sequence. A failed check stops the work. A tunnel has only two places for CAs, so if one that you made for this purpose is active, keep its `ca.crt` and neither create nor add another. This procedure is "Your own server certificate".